"Is your application in review, declined, or still approved?" is what a platform asks first when one of its end customers, who applied to Anthropic for zero data retention (ZDR), doesn't show as approved. The follow-up is: "Did you link the user profile to the organization that Anthropic approved?" These questions are needed, in that order, because the Claude API response states no cause. It shows only the status of `data_retention_exemption` on the end customer's user profile, which may be something other than `active` or may be absent.